Rather than touch the large .NET solution behind a furniture maker's order system, Helga wants a throwaway sandbox to see Claude write assembly tips. The Claude API C# quickstart starts from a fresh console project and adds the Anthropic C# SDK:

```bash
dotnet new console -n ClaudeQuickstart
cd ClaudeQuickstart
dotnet add package Anthropic
```

She then replaces everything in `Program.cs`. The file opens with two `using` lines, `Anthropic` and `Anthropic.Models.Messages`, and ends by printing each text block of the reply with `Console.WriteLine(textBlock.Text)`:

```csharp
using Anthropic;
using Anthropic.Models.Messages;

var client = new AnthropicClient();

var message = await client.Messages.Create(new MessageCreateParams
{
    Model = Model.ClaudeOpus5_6,
    MaxTokens = 1000,
    Messages =
    [
        new UserMessageParam { Content = "Give tips for assembling a flat-pack bookshelf." },
    ],
});

foreach (var block in message.Content)
{
    if (block.TryPickText(out var textBlock))
    {
        Console.WriteLine(textBlock.Text);
    }
}
```

After signing in with `ant auth login` or setting `ANTHROPIC_API_KEY`, Helga starts the program with `dotnet run`.